**Q: I uploaded a Skill and have its ID. Where does it go in a Claude API Messages request? I tried looking for a top-level skill parameter.**

It goes inside the container configuration. The `container` argument of `messages.create` holds a `skills` array, and each entry in that array names a `skill_id` and a `version`. In Python, with `skill` being the object returned by `client.skills.create`, the argument for a Skill you uploaded looks like this:

```python
container={
    "skills": [
        {
            "type": "custom",
            "skill_id": skill.id,
            "version": "latest",
        }
    ]
}
```

The entry uses `"type": "custom"`, your Skill's ID, and `"latest"` as the version. The same request must also turn on the code execution tool, because Skills on the Claude API run inside its container.